**Compose, not Kubernetes. What's the verify command before I adopt the CA that setup added to our MCP tunnel?**

For a Claude Enterprise MCP tunnel on Docker Compose, go to the install's deployment directory on the first host and run this with OpenSSL 3:

```bash
sudo openssl verify -no-CApath -no-CAstore -CAfile data/ca.crt data/tls.crt
```

It tests whether the stored certificate authority (CA), `data/ca.crt`, signed the stored server certificate, `data/tls.crt`. When it prints `OK`, carry on with the switch: confirm that the proxy serves the new certificate, then check the CA fingerprint with an Owner. When it prints anything else, go no further and revoke nothing. A research preview tunnel in claude.ai must be on release 3.0.0 or later for this procedure.